**Accepting machine-to-machine tokens on an MCP server**

When a background service, CI/CD pipeline or daemon calls a Model Context Protocol (MCP) server, no person has approved the access in a browser. Every request carries a bearer token instead, and the server is required to check two things about it every time: that the access token is valid, and that its audience is valid. These per-request checks are a condition for accepting tokens issued under the OAuth Client Credentials extension, whose identifier is `io.modelcontextprotocol/oauth-client-credentials`.